Two colleagues who can both message the same agent's sessions draw on the same access to a protected MCP server. The same holds for anyone able to start a session for that agent. The reason is that the JWT which a self-hosted Claude Managed Agents server trades for an OAuth token identifies the agent rather than a user. That JWT is a workload authorization grant, available in beta within agent identity.